# When a Type Name Reveals Its Endpoint, and When It Does Not

Requests in the Anthropic C# SDK travel one of two paths. `client.Messages.*` is the non-beta path of the Claude API's Messages endpoint and works with types from `Anthropic.Models.Messages`. `client.Beta.Messages.*` is the beta path and works with types from `Anthropic.Models.Beta.Messages`. A reader of unfamiliar C# code can often tell the path from the type names alone, but two names give nothing away.

**Names that carry the signal.** Tool definition classes are the clearest case: a class named `Tool*` is a non-beta definition, and a class named `BetaTool*` is its beta-endpoint counterpart. `BetaMessage` and `BetaRequestMcpServerUrlDefinition` also belong to the beta namespace, as do the configs for context editing and for compaction. Any of these in a method means the call should go through `client.Beta.Messages.*`. `ToolUseBlock` and `ToolResultBlockParam`, which have no prefix, are non-beta types in `Anthropic.Models.Messages`.

**Names that are ambiguous.** `MessageCreateParams` is defined in both namespaces under exactly the same name, and so is `Speed`. Neither has a `Beta` prefix on the beta side, so only the `using` directive or a fully qualified name shows which one is meant.

| Name in the code | Namespace | Client path |
|---|---|---|
| `Tool*` definitions | `Anthropic.Models.Messages` | `client.Messages.*` |
| `BetaTool*`, `BetaMessage` | `Anthropic.Models.Beta.Messages` | `client.Beta.Messages.*` |
| `MessageCreateParams`, `Speed` | both | the one matching the call |

For the last row, start from the call site. A method that invokes `client.Beta.Messages.*` needs the beta `MessageCreateParams` and the beta `Speed`, and a method that invokes `client.Messages.*` needs the versions from `Anthropic.Models.Messages`.